Claude Tag is Claude working inside a team's Slack channels, available to Claude organizations on a Team or Enterprise plan. Its setup has two jobs: it connects Claude to the Slack workspace, and it turns Claude Tag on. Access to the team's other tools is a separate matter. Claude is given access to systems such as an issue tracker or a data warehouse after setup, once Claude Tag has been launched.